**Decision guide: which streaming interface to use for Claude in the Python SDK**

Anthropic's Python SDK has two ways to stream a Claude response, meaning to receive it in pieces as it is generated. In the snippets, `client` is the SDK client, `model` is the model name and `messages` is the conversation so far.

**You want to see every event.** Pass `stream=True` to `client.messages.create` and iterate. You receive the raw events, and parsing them is your job.

```python
stream = client.messages.create(
    model=model,
    max_tokens=1000,
    messages=messages,
    stream=True
)

for event in stream:
    print(event)
```

**You want text to show to a user.** Open `client.messages.stream` in a `with` block and loop over `stream.text_stream`. This simplified interface extracts the text content and automatically filters out everything else. Since text is usually all that a display needs, it is the simpler choice.

```python
with client.messages.stream(
    model=model,
    max_tokens=1000,
    messages=messages
) as stream:
    for text in stream.text_stream:
        print(text, end="")
```

**You want live text and also the whole message.** Stay with `client.messages.stream` and call `stream.get_final_message()` after the loop, still inside the `with` block. It returns the assembled message object once streaming completes, ready for database storage, conversation history or further processing.

```python
with client.messages.stream(
    model=model,
    max_tokens=1000,
    messages=messages
) as stream:
    for text in stream.text_stream:
        pass  # Send to client in real application

    final_message = stream.get_final_message()
```

| Need | Use |
|---|---|
| Raw events | `messages.create` with `stream=True` |
| Text only | `stream.text_stream` |
| Complete message afterwards | `stream.get_final_message()` |